**Q: I deleted `~/.claude` and the next day it was back. I thought only the Claude Code command-line tool used that folder?**

The CLI isn't the only writer. The Claude Code VS Code extension, the JetBrains plugin, and the Desktop app also write to `~/.claude/`. If any one of them is still installed, the directory is recreated the next time that program runs.

Order matters for a complete removal of Claude Code. First uninstall the VS Code extension, the JetBrains plugin, and the Desktop app, and then delete the configuration files. On macOS, Linux, or WSL, the user-level files are removed with:

```bash
rm -rf ~/.claude
rm ~/.claude.json
```

Deleting these files removes all your settings, allowed tools, MCP server configurations, and session history.